Knitters using a pattern assistant complain that "see page 5" opens a page with nothing relevant, and that the highlighted steps include one extra row. The app accepts PDF patterns, plain text notes and step lists, and shows where each answer came from.

It is misreading the positions returned by citations in the Claude API, used here with `claude-opus-5-6`. Every end position is exclusive, so it marks the first unit outside the citation. Page numbers for PDFs count from 1, which means a range from 4 to 5 covers page 4 alone. Character indices for plain text count from 0, and Python's `text[start_char_index:end_char_index]` selects the cited span without adjustment. Step lists sent as custom content documents (your own content blocks, with no further chunking) use 0-based block indices into the `content` list, so a range from 2 to 4 covers the third and fourth blocks.